Splitting complex healthcare features into manageable tasks and producing implementation plans automatically were project management jobs given to Claude Code during a pilot at Medgate, a telemedicine company serving Switzerland and Germany. For this work, Claude Code analyzed Jira tickets and issues from Azure DevOps. Anthropic's case study presents it as an extension of the pilot beyond writing code.